**Keeping people in charge of actions a model takes through MCP**

A user may want to choose what a model can reach in one conversation, confirm a single action before it runs, allow safe operations in advance, or review afterwards what was done. An AI application built on the Model Context Protocol (MCP) can meet each wish with a control over tools, the server-run functions that the model calls. The matching controls are a tool display in the UI, approval dialogs per execution, permission settings for pre-approval, and activity logs covering all executions and their results. Applications can add them for trust and safety.